**Any way to preview a Claude Code plugin before installing?**

Check the plugin's details. Running an install command such as `/plugin install github@claude-plugins-official` inside a session opens those details before anything is installed. Claude Code shows three things there: what the plugin will install, an estimate of its context cost, and a plain warning that Anthropic doesn't control what is inside third-party plugins. The preview matters because a plugin, which can bundle skills, subagents, hooks and MCP server configs, runs code on your machine with your privileges.